**Checking a batch from the command line on `api.anthropic.com`**

With an API key and a batch ID stored in shell variables, one command fetches a Message Batch from the Claude API:

```bash
curl https://api.anthropic.com/v1/messages/batches/$MESSAGE_BATCH_ID \
    -H 'anthropic-version: 2026-10-21' \
    -H "Authorization: Bearer $ANTHROPIC_API_KEY"
```

The URL ends with the batch ID, and the request has two headers and no body. The key follows the word `Bearer` in the `Authorization` header. This `GET` request is the Message Batches API operation known as Retrieve a Message Batch.